A vendor sells a price-monitoring agent that browses retailers' sites. Customers install it against their own cloud accounts, some on Amazon Bedrock, some on Google Cloud, some on Microsoft Foundry. The developer keeps a lookup table of models per customer and would like one default.

The agent uses the browser and computer use SDK toolsets, beta Python and TypeScript classes that connect Claude to a browser or desktop over the Messages API. Their model support varies by platform. Six models appear on every list: Claude Opus 5.5, Opus 5, Opus 4.8, Sonnet 5.5, Sonnet 5, and Haiku 5.5.

Any of the six works as a default across the Claude API, Amazon Bedrock, Claude Platform on AWS, Claude Models on Google Cloud (Anthropic managed or Google managed), and Microsoft Foundry (hosted on Anthropic or on Azure). Claude Opus 5.6 would not, since Bedrock and Azure-hosted Foundry don't list it.